Account, access, and billing questions share one destination when you use Claude Models on Google Cloud (Anthropic managed), the Claude API that Anthropic runs and that you reach through your Google Cloud project. Although Anthropic operates the API, these three topics are not Anthropic's to handle. Suppose your finance team asks about an amount billed for Claude usage on the project. You would take that question to Google Cloud Support at https://cloud.google.com/support.